In a planning meeting, a core facility manager hears a team lead say the hard part "should be fine" and that they will get the simple pieces done first. Asked what result would make them stop, nobody answers.

All three moments match behavioral warning signs listed in the risk assessment skill of Anthropic's bio-research plugin. According to the skill, a project is showing trouble when people rationalize why high-risk assumptions will "probably work out," when they plan to "start with the easy stuff" while avoiding risk tests, and when they cannot articulate clear go/no-go criteria. Go/no-go criteria are the results, stated ahead of an experiment, that mean "go" and those that mean "pivot" or "stop."

The manager can ask the team to write those criteria for their riskiest assumption and to test it before the easy work.